**Q: Does `docker compose run --rm -T setup` prompt for a token by itself? Claude Enterprise MCP tunnel, and I'm unsure when the short form is enough.**

The short form is the whole command only when setup needs no token, as when you supply your own certificate authority (CA):

```bash
docker compose run --rm -T setup
```

If setup does need a token, or you were issued a new setup token, use the wrapper below. The wrapper prints the prompt, and you paste the setup token there:

```bash
(
  printf 'Setup token: '; read -rs API_TOKEN; echo
  export API_TOKEN
  docker compose run --rm -T -e API_TOKEN setup </dev/null
)
```

Both forms run from the install's deployment directory and on the first host only, because setup on an added host can add a second CA and replace that host's certificate. Keep `data/` in place for the run.